The clinical-trial-protocol skill in Anthropic's anthropics/healthcare repository gives its Step 3 five jobs, in order. It verifies that Step 2 is complete. It reads the protocol template named in the metadata, along with the shared guidance. It synthesizes intervention-specific content for Sections 6-7 of the protocol. It writes those sections to a new file, `waypoints/03_protocol_intervention.md`. Finally, it updates the protocol metadata tracking file.